To get a colleague a copy of the acceptance record, enter their address before accepting, and make sure it shares a domain with the email address given at account setup. Claude Models on Google Cloud (Anthropic managed) permits just one extra address, and none at all if the setup address belongs to a public email provider. The record confirms acceptance of Anthropic's Business Associate Agreement (BAA) for HIPAA readiness, and Anthropic sends it to the account setup address. Organizations where a workspace has a customer-managed encryption key might not receive it by email.